**Session resource (Claude Managed Agents, Java SDK)**

A session resource is the mechanism that mounts a GitHub repository into a Claude Managed Agents session. In the Anthropic Java SDK, where Managed Agents lives under `client.beta()`, the resource travels inside the parameters of `client.beta().sessions().create(...)`. The session also names an agent, which must already exist, and an environment.

```java
var session = client.beta().sessions().create(SessionCreateParams.builder()
    .agent(agent.id())
    .environmentId(environment.id())
    .asyncTools(BetaManagedAgentsSessionAsyncToolsEnabledParams.builder().build())
    .addVaultId(vault.id())
    .addResource(BetaManagedAgentsGitHubRepositoryResourceParams.builder()
        .url("https://github.com/org/docs-site")
        .mountPath("/workspace/docs-site")
        .authorizationToken("ghp_your_github_token")
        .build())
    .build());
```

Here `vault` is a previously created vault that holds the GitHub MCP credential.